**Judge launches and worker launches in math-proof's siege skill, compared**

The math-proof plugin's `/math-proof:siege` skill runs on three sub-agents: `math-proof-judge`, `math-proof-worker` and `math-proof-worker-deep`, normally listed with the prefix `math-proof:`, as in `math-proof:math-proof-judge`. The judge writes queries and keeps the ledger of claims; workers answer the queries. DIR is the run directory's absolute path, and {Q} is a query file stem such as round2_q3, extra_q1, r3_q2 or r3_verify.

| | Judge launch | Worker launch |
|---|---|---|
| Sub-agent | `math-proof-judge` | In round waves, `math-proof-worker` before round ESC_ROUND, then `math-proof-worker-deep` from that round on |
| Instructions | The brief for that step | One fixed prompt: read DIR/{Q}.md first, write DIR/{Q}.answer.md along the way, end with `=== END OF ANSWER {Q} ===` |
| Problem text | Appended after the brief | Placed at the end of the prompt |
| Authoritative problem | DIR/problem.md | DIR/problem.md |

For the judge, the appended copy follows a blank line and this line:

```
Problem statement (for reference — DIR/problem.md is the authoritative text; go by the file wherever this copy differs or looks garbled):
```

The orchestrating session pastes the complete file byte for byte, never retyped and never from memory, so that the judge's first request already holds the problem. The copy alters no instruction in the brief, and the judge still may not copy the problem statement into query files.

Both kinds of launch share one discipline. The orchestrator substitutes DIR and the bracketed slots and otherwise sends the text verbatim, adding no hints, encouragement, deadlines, opinions about the problem or summaries of results.